The Dazzer plugin, which gives a person and their team's AI tools a shared memory to read from and save to, runs no hooks or scripts on the user's computer, according to its listing in the Claude plugin marketplace. What the listing says it does instead is connect the AI to Dazzer, with sign-in through a Dazzer account, and add skills that carry Dazzer's rules for using the memory.